Entra Workload Identity is the identity to set up when a workload on Azure Kubernetes Service (AKS) federates with the Claude API. Its counterpart, a managed identity, covers VMs, VM Scale Sets, App Service, Functions and Container Apps. The choice affects only how the workload obtains its Microsoft Entra token. In either case the token shown to Anthropic carries the tenant-specific Entra issuer and holds the managed identity's object ID in both the `sub` and `oid` claims.